Before a Helm upgrade of a Claude Enterprise MCP tunnel is applied, every `image` it would deploy needs a digest that was either verified or built for the new release. If any image lacks one, stop. The file to inspect is `rendered.yaml`, produced in the directory containing `values.yaml` by passing the verified chart version and digest to `helm template`:

```bash
helm template mcp-tunnel \
  oci://us-docker.pkg.dev/anthropic-public-registry/charts/tunnel:<chart-version>@<chart-digest> \
  -n mcp-tunnel \
  -f values.yaml > rendered.yaml
```